A finance lecturer, Tomasz, is preparing a practical module in which students study companies' results, look for stocks worth examining, and write a first full report on one of them. He wonders whether a single add-on for Claude is meant for all three activities.

Equity Research, a plugin in the Claude plugin marketplace, is presented for that combination. Its listing states the purpose in one sentence: "Analyze earnings, generate investment ideas, and draft initiating coverage reports using structured equity research workflows." Each of Tomasz's activities has a match there: analyzing earnings, generating investment ideas, and drafting initiating coverage reports. According to the listing, the work is done through structured equity research workflows.

Tomasz can add the plugin with the "Add to Claude" link on claude.com/marketplace/plugins/equity-research and then phrase each assignment as a request, such as "Screen for high-conviction investment ideas in the enterprise software sector".